**Q: Before it starts predicting questions, what does the cold-call prep skill in Anthropic's Law Student plugin need to figure out about my reading?**

Step 1 of `/law-student:cold-call-prep` (anthropics/claude-for-legal) is called "Identify the reading + professor," and it settles four things:

- the case name and citation
- the professor, taken from the class list in `~/.claude/plugins/config/claude-for-legal/law-student/CLAUDE.md`, because tone and focus vary by professor
- the class or subject area
- where the case falls in the syllabus

The syllabus position is there for context. The skill asks whether this is the first case on the topic, a narrowing case, or a counterexample. Question prediction follows in Step 2.